Adding your connector for an entire organization by accident is one possible result of trying the **Continue with Claude** dialog box (beta) with the wrong Claude account. Another is a test that gets blocked. Both can happen on Team and Enterprise plans. To avoid them when testing sign-up from your connector on claude.ai, use an account that can add connectors and, where possible, one on a Free, Pro, Max or Ultra plan.